A freelance developer named Tunde is scoping a members' site for a climbing gym. His checklist is long: separate environments, deploys that come from his Git repository and from pull requests, the gym's own web address, logs for troubleshooting, and a database with member sign-in. Before choosing a Claude plugin for AWS hosting, he wants to know how much of that list one plugin reaches.

The AWS Amplify plugin on the Claude marketplace names every item. For AWS Amplify Gen 3, its listing covers environments, Git and pull request deploys, custom domains, and logs. It also covers a managed Postgres backend with sign-in and row level security, meaning access rules applied to individual database rows.

These topics appear in the listing's Gen 3 description, so they apply when Tunde builds on that generation. He can add the plugin through "Add to Claude" at claude.com/marketplace/plugins/aws-amplify.